A boundary around AI use can be crossed quietly, and one Claude Academy exercise has learners rehearse how that might happen. Before the rehearsal, they build a map of the places where AI really appears in their own practice. The exercise is titled "Where Your Practice Actually Sits", and it belongs to "AI roles as Delegation outcomes", Lesson 7 of the course "AI Fluency for Creative Work".